**Q: I've used the Common Room plugin for a while and figured the action-level rows already include each contact's name and job title. Do they?**

They don't. In the plugin's manager-report skill, a drill-down row (one row per individual action) gives the date, rep, action type, play, destination, `status`, contact email, domain and `recordId`. Failed sends are included, which is why the skill has Claude show the `status`.

Names and titles come from a separate `list_objects` call with the contact's `id` and `properties: ["fullName","title"]`. That takes one call per contact, so the skill has Claude fetch names and titles only for the rows it shows.